# Standard or beta: choosing streaming classes in the Claude PHP SDK

The Claude PHP SDK exposes messages in two places, `$client->messages` and `$client->beta->messages`. Streaming code has to use the classes that match the one it calls. Two decisions follow: which namespace supplies the event and delta classes, and which factory creates the `MessageAccumulator`, the helper in `Anthropic\Lib\Streaming` that assembles a final message from events.

| Stream opened on | Event and delta classes | Accumulator factory |
|---|---|---|
| `$client->messages` | `Anthropic\Messages` | `MessageAccumulator::forMessages()` |
| `$client->beta->messages` | `Beta`-prefixed, in `Anthropic\Beta\Messages` | `MessageAccumulator::forBetaMessages()` |

For a standard stream, one loop can print text live and feed the accumulator. Here `$stream` is the result of `$client->messages->createStream()`:

```php
use Anthropic\Lib\Streaming\MessageAccumulator;
use Anthropic\Messages\RawContentBlockDeltaEvent;
use Anthropic\Messages\TextDelta;

$accumulator = MessageAccumulator::forMessages();
foreach ($stream as $event) {
    $accumulator->accumulate($event);
    if ($event instanceof RawContentBlockDeltaEvent && $event->delta instanceof TextDelta) {
        echo $event->delta->text;
    }
}
if (!$accumulator->isComplete()) {
    throw new RuntimeException('The stream ended early');
}

$message = $accumulator->message();
echo $message->usage->outputTokens, "\n";
```

Text is echoed only for content block delta events whose delta is a `TextDelta`, while every event goes to `accumulate()`. After the loop, `message()` yields the finished message and its output token count.

Moving this loop to the beta interface means changing both table columns together: the `use` lines for events and deltas point at the `Beta`-prefixed classes, and the factory becomes `forBetaMessages()`.